Preserved thinking is the Anthropic documentation page that a Claude API cost plan consults under one condition: a lever (a proposed way to cut spend) edits conversation history, the `system` prompt, or `tools`. In the `/claude-api cost-optimize` workflow, the page is required in that case, and it governs which history edits are valid. The client-side prune recipes in the platform guide "Optimizing for cost and intelligence" and in the cookbook "Cost optimization on the Claude API" do not account for preserved thinking.